A team that already thinks in agents, tools, and sessions, and wants to stop operating the process its agent runs in, can move from the Claude Agent SDK to Claude Managed Agents, which is in beta. Those concepts carry over, while execution shifts from the team's own process to infrastructure that Anthropic runs. For that reason the migration is largely translation: for example, the SDK's `ClaudeAgentOptions` object becomes an agent created through the API, and `ClaudeSDKClient` becomes a session.